**`session.status_idle` after a repeated tool call answer**

`session.status_idle` is a session's idle event, and in self-hosted Claude Managed Agents 0.20.0 it might not follow a repeated answer to a tool call. The case arises when a client approves, denies, or sends a result for a call that's already closed. Don't wait for `session.status_idle` after such an answer. Clients that answer tool calls might need a change for this when you upgrade from 0.18.0.